`ant apply` takes Claude Managed Agents agents and environments that are written as version-controlled files and syncs them. An agent is the persisted configuration of model, prompt and tools, and an environment is the template for container provisioning. The command belongs to the `ant` CLI:

```
ant apply
```

A person can run it by hand, or a CI pipeline can run it. Both kinds of resource are relatively static, and files plus this command are the recommended way to manage them.